Diego maintains the screening rules for his company's Claude usage. His report lumps all blocked requests together, and he wants separate counts for typed messages, actions the model tried to take, and uploads. In the Compliance API feed (`GET /v1/compliance/activities`), each `inference_hooks_request_denied` activity has an `event` field for this. It names the hook event that the organization's Inference hooks endpoint denied, and it is the same value the endpoint received as `type`.

- `"prompt"` is the request's prompt, inspected before the model ran.
- `"tool_call"` is the tool calls in a model response, inspected before any of them ran.
- `"file"` is an uploaded file, inspected before it was stored.

The field is optional, and an absent `event` means `"prompt"`. Diego's grouping code counts those entries as prompt denials instead of placing them in an unknown bucket.